`programs.efs` in a Claude API `UserProfile` object gives the profile's standing in Enterprise Frontier Safeguards, an Anthropic program. It is `null` unless the platform's attestation for the program is in place on this profile, or the entity the profile represents has applied to the program. A list of user profiles does not report the program and shows `null` for every profile, so the profile must be retrieved to read it. `programs` is absent under the `user-profiles-2026-09-04` and earlier beta headers.